Max, Team and Enterprise were the plans that received two new Claude features in beta on May 1, 2025, while Pro was told to expect them soon. Web search had a wider rollout that day, reaching all Claude.ai paid plans globally. The two beta features that Anthropic released were advanced Research, for deeper investigations, and Integrations, for connecting apps and tools to Claude.